# Spot the bug: four TypeScript snippets for the browser toolset

Every snippet below comes from a loop that uses the beta browser toolset in the Anthropic TypeScript SDK without the tool runner. `browser` is the driver, your subclass of `BetaAbstractBrowserToolset20260801`. Find the flaw before you read the fix.

## Snippet 1

```typescript
tools: [browser],
```

That form belongs to Python, where `tools=[browser]` is right. A TypeScript `client.beta.messages.create` request needs `tools: [browser.toJSON()]`.

## Snippet 2

```typescript
block.type === "tool_use" && block.toolsetName === browser.toolset_name
```

The spellings are swapped. The driver exposes camelCase `toolsetName`, and the block keeps `toolset_name`:

```typescript
const calls = response.content.filter(
  (block): block is Anthropic.Beta.BetaToolUseBlock =>
    block.type === "tool_use" && block.toolset_name === browser.toolsetName
);
```

## Snippet 3

```typescript
const results = await Promise.all(calls.map((call) => browser.toolResult(call)));
```

This hands every call to the driver without looking at any outcome, although the browser use tool requires a stop at the first failure. Go through the calls one at a time. After each `await browser.toolResult(call)`, set `failed = result.is_error === true`. While that per-turn flag is true, give the remaining calls an error result with their `toolset_name` and the text "Not executed: an earlier action in this turn failed." instead of running them.

## Snippet 4

```typescript
messages.push({ role: "assistant", content: calls });
messages.push({ role: "user", content: results.filter((r) => !r.is_error) });
```

Both lines discard something. The `assistant` message should hold all of `response.content`, not just the filtered calls. The `user` message that follows should hold one `tool_result` block for each toolset call of the turn, in call order, and that includes the failed call and the skipped ones:

```typescript
messages.push({ role: "assistant", content: response.content });
messages.push({ role: "user", content: results });
```